A university lab's research assistant is mapping a handbook nested five levels deep in the wiki. He wants everything below the main page, a trail from the top for any one page, and the top-level pages of the space.

Three Confluence v2 endpoints cover this, as documented by the confluence-api skill in Anthropic's claude-tag-plugins repository:

```
GET /api/v2/pages/{id}/descendants?depth=5
GET /api/v2/pages/{id}/ancestors
GET /api/v2/spaces/{spaceId}/pages?depth=root
```

The first returns descendants, and its `depth` ranges from 1 to 10 with a default of 2, so he has to raise it to reach five levels. The second returns the ancestor chain from root to parent and excludes the page itself, so he adds the page to finish the trail. The third lists a space's pages, and there `depth` is a word, either `all` or `root`.